Prefill and sampling parameters both appear on Anthropic's list of example settings that can return a 400 error on Claude Sonnet 5.6 (`claude-sonnet-5-6`). Prefill means that the request supplies the start of the assistant's reply, and sampling parameters influence how output tokens are chosen. Forced tool use is named with them, and the three are examples, not a complete list. Settings of this kind are covered in the "Request requirements" part of the Claude Sonnet 5.6 migration guide.